**Plugin reloads and live MCP connections in Claude Code**

A plugin reload in Claude Code does not drop every Model Context Protocol (MCP) connection. Plugin servers whose configuration has not changed keep their live connections through the reload. Claude Code treats another case the same way: when the session's MCP server list is replaced from the Agent SDK and the new list does not name those plugin servers, their live connections are kept as well.